**One leak that all three egress modes share**

Any address is a possible destination for data hidden in a ping if the cluster's network plugin lets pings bypass network policies. A self-hosted Claude Managed Agents sandbox on Kubernetes is exposed to this under `publicInternet`, under `gateway` and even under `closed`, the three values of `egress.mode` in `cma-values.yaml`. Dropping echo requests on each sandbox node ends the exposure. Only some plugins behave this way, so test your own cluster; a known example is kube-router in k3s.